# Near-miss review: debugging a Claude API prompt with a real patient file

**Background.** A telehealth team calls the Claude API from an organization with HIPAA readiness enabled. One intake summary came back poorly formatted, and an engineer proposed reproducing it with the original input. A colleague stopped the attempt. This blameless review lists what was considered.

**What the input was.** The input consisted of a prompt quoting symptoms, a photo of a referral, and a file named after the patient. Protected health information (PHI) means any individually identifiable health information, and on the Claude API it typically shows up in prompts, responses, attached images and PDFs, and associated file names or metadata. All three items counted as PHI.

**Options the engineer considered**

1. *Paste it into the Claude Console.* Not covered. An admin may enable HIPAA readiness from Console settings, but processing PHI through the Console interface is excluded.
2. *Hand it to Claude Code alongside the failing function.* Not covered. Claude Code is outside HIPAA readiness.
3. *Try a personal Claude Max account.* Not covered. The exclusion spans all consumer plans: Free, Pro, Max, and Ultra.
4. *Compare output through Amazon Bedrock.* Anthropic's HIPAA readiness doesn't reach partner-operated platforms, namely Amazon Bedrock and Claude Models on Google Cloud (Google managed). Their own compliance documentation applies.
5. *Upload the exchange to an external tracing tool.* Data processed by third-party tools or services connected to the application isn't covered either.

**What the team did.** The engineer wrote a fictional referral with the same structure and used it in the Console and Claude Code. The real file stayed on the covered path: eligible Claude API features called from the HIPAA-enabled organization.